**The `https://` scheme in MCP**

In the Model Context Protocol (MCP), version 2026-07-28, an `https://` URI stands for a resource that is available on the web. Resources are pieces of data, each identified by a URI, that servers expose to clients as context for language models. The scheme comes with a condition at the SHOULD level: a server uses it only if the client is able to fetch and load the content straight from the web by itself, with no need to read it through the MCP server.